The threshold compaction summary on a Claude message thread (beta headers `message-threads-2026-08-12` and `compact-2026-01-12`) spans the whole conversation. That coverage extends to the new messages of the very request that reached the token trigger, `tool_result` blocks being one example. When you start the new thread from the `compaction` block that holds this summary, those messages don't need to be sent again.